The AI-assisted generation prompt in the plugin-dev agent-development skill, used to draft an agent for a Claude Code plugin, asks for its answer as JSON with three fields:

```
{
  "identifier": "agent-name",
  "whenToUse": "Use this agent when... Typical triggers include [...]. See \"When to invoke\" in the agent body.",
  "systemPrompt": "You are..."
}
```

This JSON is not yet an agent file. The next step is to convert it to the agent file format, which is Markdown with YAML frontmatter. The skill keeps the complete template in `examples/agent-creation-prompt.md`.